**Firewall rules that don't break Claude Desktop**

A network engineer at a manufacturing group drafts a rule to block every AI host except the group's own model provider. Her draft includes Anthropic's hosts, since she wants to keep personal accounts out.

Blocking inference endpoints other than the organization's provider's, at the firewall or secure web gateway, is the right network-level step for limiting Claude Desktop to an organization. Two hosts need different treatment, though. Claude Desktop needs `api.anthropic.com` and `claude.ai`, so she should limit them instead of blocking them. Tenant restrictions do this: they limit those hosts to the group's Claude organizations. The organizations she allows should include the one that uses the Enterprise Admin Console.

This network control still applies when a user stops using the console's settings, for example by signing out of Claude Desktop or deleting its app data.